**First time contributing a notebook to Claude Cookbooks, so I'm not in any author list yet. Will the `add-registry` command just stop when it can't find me?**

It won't stop, because its instructions cover new authors. The `add-registry` command in anthropics/claude-cookbooks tells Claude to ask you for the GitHub username of the notebook's author, then read `authors.yaml` and see whether that username exists there as a key. If the username is missing, Claude is instructed to ask you for the author's details and add them to `authors.yaml`. Those details are a full display name, a website and an avatar. Claude shows you the proposed author entry for review and adds it after you approve.